`bypassPermissions` mode in the Claude Agent SDK auto-approves tool uses, but it doesn't switch off every control. Claude Code evaluates hooks, deny rules, and any `ask` rules that apply before it reaches the permission mode step, so each of them can still block a tool. A deny rule from `disallowed_tools`, for example, denies a matching call in this mode. The cross-session messaging safeguards also stay in force.